Bookmarking the last record seen and asking only for newer ones works for most feeds that a developer at a sheet-music store consumes. With security sign-offs, an occasional record never reaches the log system.

The gap comes from timing in the Claude Platform Compliance API Activity Feed. Its usual indexing lag, the delay before an activity can be queried, is 1 minute. Any Security posture activity can take longer than that, and when it appears its `created_at` already lies in the past. A reader that only advances, whether by a saved cursor or by a `created_at.gte` that keeps moving forward, has passed that point and never sees the activity.

The fix is to read backward on each run. Every run sets `created_at.gte` to 4 hours before now, reads that entire fixed window, and drops each activity whose `id` is already stored.